Retrieving a Skill with `GET /v1/skills/{skill_id}` in the Claude API's Skills API fails with a 400 error in one leftover case from the `skills-2025-10-02` beta. That beta allowed deleting an Agent Skill's only version, so some Skills ended up with none. Without the beta header, such a Skill has no current version for the endpoint to return, and list responses omit it as well.

```http
GET /v1/skills/skill_01AbCdEfGhIjKlMnOpQrStUv
```

Both symptoms last until a version is uploaded to the Skill. Deleting the Skill is possible in the meantime.